Input property names, the keys that a Claude Managed Agents (beta) custom tool lists under `properties` in its `input_schema`, have their own length and character rule. Each is 1 to 64 characters long and may use letters, digits, underscores, dots, and hyphens. All three names in this schema are valid, while a key containing a space or a slash would not be:

```json
{
  "type": "object",
  "properties": {
    "customer_id": { "type": "string" },
    "filter.status": { "type": "string" },
    "ship-to": { "type": "string" }
  }
}
```